**One store for MCP tokens and environment-variable secrets**

A single agent might need a token for a Linear MCP (Model Context Protocol) server and also a key for a command-line tool. Claude Managed Agents keeps both kinds of secret in one type of store, with Anthropic managing them for you. The server token is saved as `mcp_oauth` or `static_bearer`. The command-line key is saved as `environment_variable`, except on self-hosted sandboxes, which don't support that type yet. The store that holds these two categories is called a vault.